**Locating an edit behind a proxy that drops the header**

An application on Claude Opus 5.5 may never see the `anthropic-thinking-prefix-mismatch` header: it is unpublished, can be missed on streamed responses, and a partner cloud's proxy is not guaranteed to forward it. The request that altered the history behind a thinking block can still be found. On every Claude API call, hash the `messages` up to each replayed thinking block, the name-keyed `tools` and the canonical `system`, then look for the request where a hash changed. These hashes form the client-side digest of the bound parts.